Within 24 hours is the deadline for reporting a serious adverse event to the sponsor, while the report to the institutional review board follows that board's timeline. Whoever files these reports also obtains informed consent, supervises and trains staff, keeps data accurate, accounts for study supplies, reports protocol deviations, makes IRB submissions, remains available for FDA inspection and ensures compliance with 21 CFR 50, 56, 312/812 and ICH-GCP. The clinical-trial-protocol skill in Anthropic's anthropics/healthcare repository gives this role, in protocol Section 10.5, to the Principal Investigator.